A developer at a sales-coaching company wants to capture video of whoever is talking during a Zoom call, in ordinary high definition, and is unsure what settings to pass. The RTMS SDK quickstart in the partner-built Zoom plugin, part of the anthropics/knowledge-work-plugins repository, covers this case. RTMS delivers media from meetings, webinars and Video SDK sessions to an application, and the `@zoom/rtms` client takes its video settings through `setVideoParams`:

```javascript
client.setVideoParams({
  contentType: 3,    // RAW_VIDEO
  codec: 7,          // H.264
  resolution: 2,     // HD (720p)
  fps: 25,
  dataOpt: 3         // Single active speaker
});
```

Most of the settings are numeric codes. Here 3 for `contentType` means raw video, 7 for `codec` means H.264, 2 for `resolution` means 720p, and 3 for `dataOpt` means the single active speaker. The `fps` value of 25 is the frame rate itself.